**I expected the invite list to hold only open invitations, yet people who joined ages ago are in there. Bug? And can I ask for two states at once?**

That's the intended behavior. For a Claude Enterprise organization, the Admin API's `GET /v1/organizations/invites` spans all three states, `pending`, `accepted` and `expired`, with the most recent invites first. Narrow it with `statuses[]`, passed once per state you want: `statuses[]=pending` alone gives open invitations, and adding `statuses[]=expired` includes lapsed ones. The call needs the `read:members` scope. Unfiltered, in Python:

```python
client = anthropic.Anthropic()

invites = client.organization.invites.list(limit=20)

for invite in invites:
    print(f"{invite.id}: {invite.email} ({invite.status})")
```